Nothing has to be rewritten or redeployed in an application whose organization previously declined global routing for Claude. Calls made with that workspace's keys still run on US-based infrastructure, even when they never mention a geo, because an omitted `inference_geo` falls back to the workspace default. Claude Platform set that default for the workspace, along with a list that permits only the US. The two migrated data residency values are `default_inference_geo: "us"` and `allowed_inference_geos: ["us"]`, and they continue to enforce what the legacy opt-out enforced.